To archive a Claude Managed Agents memory store on Amazon Bedrock from a shell, set `AWS_REGION`, `MEMORY_STORE_ID` (an ID of the form `memstore_...`) and the three AWS credential variables, then send a POST without a body. The action is irreversible, so confirm the ID first.

```bash
curl https://bedrock.$AWS_REGION.amazonaws.com/anthropic/v1/memory_stores/$MEMORY_STORE_ID/archive \
    -X POST \
    -H 'anthropic-version: 2026-10-21' \
    -H 'anthropic-beta: managed-agents-2026-04-01' \
    --aws-sigv4 "aws:amz:$AWS_REGION:bedrock" \
    --user "$AWS_ACCESS_KEY_ID:$AWS_SECRET_ACCESS_KEY" \
    -H "x-amz-security-token: $AWS_SESSION_TOKEN"
```

This command calls the beta endpoint named Archive a Memory Store.